**Q: Can I let the agent decide whether a background check on a vendor passed, by reading what the tools return, and then release the purchase order?**

Don't make that reading your safeguard. In a Claude Managed Agents (beta) session with async tools, tool output is untrusted. A result can carry text from outside your control, such as an email, a ticket, or a fetched page, and a script can pass it to the agent. An attacker who can influence that text might try to redirect the agent, which is called indirect prompt injection.

Timing adds a second problem. While the vendor check is still open, the agent might take outside text for that call's result. Hold the purchase order back with `always_ask` on the tool that releases it, or with an approval check in your own code that performs the release.